Reading the logs of his wedding planning app, a solo developer finds something he suspects is a bug. A couple asked about a June date, and one reply from Claude came back asking for three things at once: venue availability, caterer prices and the weather history.

Nothing is broken. On Claude Platform this is parallel tool use: a single Claude response contains calls to several tools. In the Messages API, a call appears as a `tool_use` block, so this response holds three of them.

His code should expect several calls per response and go through all of them. For each call that finishes right away, it formats a `tool_result` block whose `tool_use_id` identifies the call being answered and whose `content` carries the output. Some of the tools in such a response can also be async tools, meaning slow work run in the background, on models that support that feature.